**I'm new to the Anthropic Go SDK. Could someone show me a minimal two-turn conversation with a message thread?**

Message threads are a beta feature that stores the conversation on the server. Create the thread with the model, token limit and system prompt, then send only the new message on each turn:

```go
thread := client.Beta.Messages.NewThread(anthropic.BetaMessageThreadCreateParams{
	Model:     anthropic.ModelClaudeSonnet5_6,
	MaxTokens: 1024,
	System:    []anthropic.BetaTextBlockParam{{Text: "You are a concise assistant."}},
})

first, err := thread.Send(ctx, anthropic.BetaMessageThreadSendParams{
	Messages: []anthropic.BetaMessageParam{anthropic.NewBetaUserMessage(anthropic.NewBetaTextBlock("What is a goroutine?"))},
})
second, err := thread.Send(ctx, anthropic.BetaMessageThreadSendParams{
	Messages: []anthropic.BetaMessageParam{anthropic.NewBetaUserMessage(anthropic.NewBetaTextBlock("And in one sentence?"))},
})
```

Notice that the second `Send` contains only the follow-up question. The first question and the reply to it are already part of the thread, so you leave them out.